Luis maintains a large legacy codebase and has been feeding his agent a few files at a time, stitching the answers together by hand. He wants one session with much more room.

The TypeScript Claude Agent SDK runs a session with a 1M-token context window when the `model` option names a suitable model. There are two ways to choose one:

- A model that has the window by default, such as `claude-opus-5-5`. Its sessions compact near 400K tokens by default, so Luis should expect compaction well before 1M tokens.
- The `[1m]` variant of a model that has one, such as `claude-opus-4-6[1m]`.

```typescript
import { query } from "@anthropic-ai/claude-agent-sdk";

for await (const message of query({
  prompt: "Map the billing module's dependencies",
  options: { model: "claude-opus-4-6[1m]" },
})) {
  console.log(message);
}
```

The `[1m]` suffix applies only to models that offer such a variant.